**I'm new to posting on LinkedIn and would like to share a short tutorial on something I do at work. Am I right that the Automations.app plugin has a skill meant for exactly that?**

Yes. The LinkedIn Posts Skills - Automations.app plugin on the Claude marketplace includes `linkedin-educational-howto-post`, which its listing describes as drafting a practical LinkedIn educational post. The post teaches one professional task, so a single thing you do at work fits its scope. Two further requirements appear in the skill's description: the steps are accurate, and the post includes a reproducible example, meaning one that a reader can repeat. It is one of 12 skills in the plugin, whose listed areas include tutorials along with case studies, carousels and polls.